A developer at a trivia-game company needs obscure facts tracked down across the web. The questions are hard, and she is sketching a design where Claude Fable 5 plans while a second model does the searching, hoping to spend less.

That design is an orchestrator with a worker, and it did not pay on harder browsing work in Anthropic's measurements. On the full BrowseComp set, a benchmark for browsing agents, Claude Fable 5 alone reached the accuracy of the orchestrator configuration measured on that set at 22% to 30% lower cost. Delegation did save money on 10 routine problems the model reliably solved, where a Claude Fable 5 orchestrator with one Claude Sonnet 5 worker cost about half as much.

Her questions resemble the hard set. She should begin with Claude Fable 5 alone and add delegation only if a test on her questions shows savings at equal accuracy.